An IT coordinator at a design studio keeps a spreadsheet of every add-on that staff connect to Claude. A colleague wants one that turns HTML into a link for clients, and the coordinator needs to fill in the column that records which actions the add-on exposes.

The add-on is Send, a plugin in the Claude marketplace that publishes HTML created in Claude as a sharable link. The "Tools" part of its listing has two entries:

- `CreateDocument`
- `EditDocument`

The coordinator enters both names exactly as written, each a single word with capital letters at the start of its two parts. For the neighbouring column on purpose, the plugin's tagline serves as a summary: "Create HTML in Claude. Share it with Send."